**Q: I came across Pega Blueprint in the Claude marketplace. What kind of product is it?**

Pega Blueprint is an AI-powered application design tool. Its listing in the Claude marketplace on claude.com carries the tagline "AI-speed application design, built on enterprise-grade best practices." The listing describes Blueprint as accelerating delivery across the span from early discovery to production go-live, and it says the tool keeps governance and best practices front and center while doing so. These descriptions of speed and governance are the listing's own claims about the product. The marketplace entry itself is a connector that users add to Claude so they can work with Blueprint from a conversation.